**I built a guessing game where the system prompt holds a secret word. Can I display the compaction summary to players as a recap?**

Don't show it to them. An on-demand compaction summary (Claude API beta `compact-2026-09-04`) can still contain confidential values, so keep it away from end users.

On Claude Opus 5.6 and Claude Sonnet 5.6, the default summarization prompt does address this. It directs Claude to omit values that your system prompt or system messages say not to reveal, and to preserve the rule guarding each one. It allows the summary to include whatever the user shared, such as past guesses.

A custom `instructions` string replaces that default prompt entirely, so write the same directions into yours.